**What exactly does `CLAUDE_CODE_PROCESS_WRAPPER` pass to my script?**

*I've written plenty of wrappers. Does the launcher get a command string to parse, or real arguments?*

Real arguments. Claude Code hands its command to the launcher as separate argv tokens, and the launcher's job is to `exec` them, ending with `exec "$@"`. No string needs re-parsing.

The variable wraps Claude Code's own processes, meaning those it launches from its own binary: the background service, the sessions hosted in agent view, and relaunches after an update. From v2.1.210, it also covers Remote Control session processes and split-pane agent team teammates.

Avoid relying on how tokens are spelled, since a flag can arrive as `--flag value` or `--flag=value` and that can change between versions. The variable requires Claude Code v2.1.208 or later; on Windows it is ignored.